With default settings, a week of inactivity puts a session's files at risk when self-hosted Claude Managed Agents runs on Docker Compose: after 7 idle days, the `/workspace` volume is past its limit and a check can delete it. Idle time can keep counting while the agent is paused. To set a different limit, edit the `.env` file and change `CMA_SANDBOX_WORKSPACE_KEEP`.